**Reading the raw event log of a Claude Managed Agents session, I keep passing `span.model_request_start`, `span.model_request_end` and, once, `agent.thread_context_compacted`. Errors? Anything to answer?**

None of the three is an error; `session.error` is the event that reports errors during processing. The two `span.*` events bracket a model call: `span.model_request_start` marks that model inference started, and `span.model_request_end` marks that it completed. They show where each inference begins and ends among the session's other events.

`agent.thread_context_compacted` signals that the conversation context was compacted. It lives in the `agent.*` namespace, not `span.*`, so a filter that keeps only `span.` events will miss it. Include it explicitly if you want compactions to show up beside the inference markers.